Two things that can't be reversed happen when you confirm a key for a workspace on Claude Platform on AWS. The first is the attachment itself: under CMEK (customer-managed encryption keys), the AWS KMS key can't be removed or replaced afterward. The second is a setting that the attachment switches on for that workspace, if it wasn't on before, and that you have no way to switch off. That setting is Access Transparency.